**Migration note: an MCP server is moving to a new URL**

Suppose a vendor relocates its MCP server, and each of your users has a credential for it in a Claude Managed Agents vault (beta, header `managed-agents-2026-04-01`). A vault is one end user's set of credentials, and MCP credentials are matched to servers by `mcp_server_url`.

**An update call cannot make this change.** `mcp_server_url` is a structural field, fixed at creation along with `secret_name`, `token_endpoint` and `client_id`. The editable parts of a credential are its secret values, its `display_name` and, for environment variable credentials, `injection_location`. Changing a locked field means archiving the old credential and creating a new one.

**Skipping the migration causes connection errors.** An agent that connects to the new address finds no credential with a matching `mcp_server_url`. The connection is then attempted unauthenticated, and it errors if the server demands authentication.

**Per-user steps**

1. Archive the old credential with `POST /v1/vaults/{id}/credentials/{cred_id}/archive`.
2. Create a credential in the same vault, keyed by the new URL.

**Session code stays the same.** Sessions point at the vault through the `vault_ids` list, so the Python call needs no edit:

```python
session = client.beta.sessions.create(
    agent=agent.id,
    environment_id=environment.id,
    vault_ids=[vault.id],
    title="Alice's Slack digest",
)
```

The same holds for the equivalents in other SDKs: `VaultIDs` (Go), `VaultIds` (C#), `vaultIDs` (PHP) and `vaultIds` (Java).

**Expect webhook traffic.** Every direct archival emits `vault_credential.archived`. The same event is sent for each credential when a whole vault is archived, alongside `vault.archived`. Deletion follows that pattern with `vault.deleted` and `vault_credential.deleted`. A handler that treats any credential archival as a user leaving will misread this migration.